**Worked example: one run with three imperfect inputs**

Suppose a plant on NetSuite has installed the Claude for Manufacturing plugin, and a planner says, "Pull last month's production together with the ERP." That request starts the `data-consolidate` skill. This hypothetical run follows the skill's instructions.

*Discovery.* Claude checks each file in the export folder by name pattern and header signature and reports what it took each one to be. One spreadsheet has columns for production work order, operation and hours booked, which is what an operation-actuals file carries, so it is identified as actuals. Another has part, work center, and setup and run standards, but no operation sequence column. It looks like a routing, yet a signature column listed in `reference/join-keys.md` is absent. The skill requires this file to be named as unrecognized and set aside, and the missing column is not filled in. Any other file that cannot be identified is likewise named, never skipped in silence or parsed on a guess.

*Freshness.* The quality export contains last-modified dates later than the run time. That counts as a critical finding, since the system's clock is ahead or the data was seeded with future dates, and its `as_of` values are all untrustworthy. The banner names the source and its latest such timestamp, shows no "data as of" or age for it, and its dates play no part in setting the window. The rows remain in the dataset, flagged `future_timestamp`. Sales orders with promised dates next month raise no such finding, because a promised date is a commitment.

*Connector pull.* A custom field cannot be found in this NetSuite account. Accounts are heavily configured and field names vary, so the run does not fail. Claude falls back and reports the field among the things it could not read.